**Writing to Anthropic when you are not a government authority**

Someone who is neither a regulator nor a government authority should use the separate mechanisms Anthropic offers for other inquiry types. For example, a user who wants content removed turns to Anthropic's Illegal Content Reporting mechanisms. The channel to avoid in these cases is the email address known as the Designated Point of Contact for Authorities and Regulators, since Anthropic keeps it for governmental and regulatory use.